What kind of work was Anthropic doing when it used one of your IAM roles? With an Amazon S3 bucket set up as customer-owned storage under Enterprise Frontier Safeguards (beta), AWS CloudTrail answers this with a value that labels the type of work. It's present on the record of the role assumption and repeated on all subsequent calls of that session. That value is the source identity.